Repetitive student queries can be handled by an AI teaching assistant so that professors can focus on high-value interactions with their students. Faculty time savings from this approach reached as much as 70%, an upper figure given by CEO David James Clarke IV in an Anthropic case study. He was describing what his company, Praxis AI, had seen with its Claude-powered professor digital twins.